**Legacy ZDR on Claude Platform on AWS: Console setup**

A Legacy Zero Data Retention (ZDR) arrangement changes how an organization on Claude Platform on AWS sets up customer-owned storage in the Claude Console. Such an organization uses a new workspace. While creating it, select the **Enterprise Frontier Safeguards** card and your bucket. Enterprise Frontier Safeguards is in beta, and the bucket needs to have passed **Test setup** before it is selected for a workspace.